**What is ASD-STE100 doing in a prompt for Claude Fable 5.2? Does it mean everything becomes bullet points?**

No, bullets are kept for lists of separate items. ASD-STE100 Simplified Technical English appears in Anthropic's "Communicating clearly" system prompt text for Claude Fable 5.2 reports as a style to follow most of the time:

```text
Write mostly in the style of ASD-STE100 Simplified Technical English: short sentences, one idea per sentence, active voice, and consistently using the same word for the same thing. Use a paragraph of flowing prose where ideas connect, and keep bullets for lists of separate items.
```

The text also asks for plain words in clear, full sentences, and it tells the model not to use a term or abbreviation that it made up during the work.